To limit monthly spend in a single repository, an Owner enters a US dollar amount that is measured at list price, before any discounts, with the count starting over on the first of each month in UTC. This doesn't replace the organization's other limits, which remain in force. There are two independent per-repository limits to choose from, one for PR Steward and one for Claude Code Review, and both can be set together.